**Troubleshooting: the eval score rose but the Claude-powered app is no better**

**Symptom.** After several rounds of hill-climbing (edit the app, re-run a fixed eval, keep what scores higher), the number is up but the app shows no real improvement.

**Background.** An eval that runs is not automatically an eval that can be trusted. When the measurement is broken, the loop optimizes an artifact, the result looks like a win, and nothing useful ships, which is worse than never having climbed. The eval harness is supposed to be proven sound before the first round, so the remedy is to go back and examine it.

**Possible cause 1: the score tracks a correlate.** The eval may count a behavior that someone assumed goes along with the desired outcome. Point it at the outcome itself. Where cost rules out measuring the outcome each round, label the metric openly as a behavioral proxy and confirm the winner with one run on the real eval at the end.

**Possible cause 2: retries inflate the pass rate.** Check whether the runner retries failed cases. Under strict per-attempt scoring, which is the default, a case that needed a retry to pass is a fail. Only the app's owner can choose a different rule.

**Possible cause 3: the transcripts belong to other samples.** If the harness re-ran the model to gather transcripts and graded separate outputs, the failures you read were not the ones that were scored. Change the runner so that each case's transcript and score share a single model call.